When someone asks for a review or audit of an Anthropic Cookbook notebook, the intended result is a rubric-based score together with recommendations on how to make the cookbook better. The anthropics/claude-cookbooks GitHub repository contains a skill for exactly this kind of request. It is named cookbook-audit, and its instructions live at `.claude/skills/cookbook-audit/SKILL.md`.